A 5-minute cache write on the Claude API is billed at 1.25x the input price. Cache reads are priced per model, so the gap between writing and reading varies. At list prices, Claude Haiku 5.5 reads at 0.1x input, making a write 12.5 times a read. Claude Opus 5.5 and Claude Sonnet 5.5 read at 0.05x, for 25 times. Claude Fable 5.2, Claude Mythos 5.2, Claude Fable 5.1, and Claude Mythos 5.1 read at 0.025x, for 50 times.